A freelance medical writer juggles three assignments: one study assigns treatment by chance, another hides the treatment from patients, and a third lets everyone know what is given. He wonders where a protocol explains how each design keeps results from being skewed, and at what length. In Anthropic's clinical-trial-protocol skill (anthropics/healthcare repository), the place is protocol Section 6.4, "Measures to Minimize Bias: Randomization and Blinding", with a target of 50 lines. The skill gives Claude separate content depending on the design. A randomized trial gets the randomization method and randomization code security. A blinded trial gets blinding methods and unblinding procedures. An open-label trial, in which treatment is not concealed, gets a justification of the design along with bias mitigation. Claude writes Section 6.4 in Step 3 of the skill, which saves Sections 6-7 to `waypoints/03_protocol_intervention.md`.